Long-edge and visual-token limits determine when an image is downscaled, and Claude Haiku 5.5 sets them at 2,576 pixels and 4,784 visual tokens. Code that rescales point or bounding-box coordinates between image sizes must use these values after migrating. Applying other limits, such as the 1,568 pixels and 1,568 visual tokens of Claude Haiku 4.5, can produce wrong coordinates, and no error reports the mistake.